Before each run of a brewery's recipe-scaling agent, a nightly job copies all of the agent's saved notes to a backup folder, in case the agent overwrites a good hop ratio with a bad one.

With Claude Managed Agents memory stores (public beta), that history is already kept. A store holds memories, which are small text files that persist across sessions. Each mutation of a memory produces a memory version: an immutable snapshot that is scoped to that memory and has an ID starting with `memver_`. Its `operation` field records what happened, with one of three values: `created`, `modified` or `deleted`.

These versions give the brewery an audit trail of every change, whereas the nightly copy captures only one state per day. They also support point-in-time rollback, for returning to the earlier ratio, and redaction, for a past version whose content should never have been written.